Back from a week off, an account executive faces a full outreach inbox. He needs to know which prospects are waiting for an answer, which threads he hasn't opened and where one particular exchange went.

His inbox is in La Growth Machine (LGM), a multichannel sales outreach platform, and the La Growth Machine extension for Claude includes five tools for reading and finding conversations:

```
get_conversation_messages
get_conversations_to_reply
get_unread_conversations
get_favourite_conversations
search_conversations
```

The names match his tasks. `get_conversations_to_reply` and `get_unread_conversations` address the backlog, `search_conversations` addresses the missing exchange, and `get_conversation_messages` addresses the messages within a thread. `get_favourite_conversations`, spelled the British way, covers favourites. Once the extension is installed with his LGM API key, he can ask Claude about these conversations.